Lowering effort on the agent's model is the available route when someone would like an agent to run without thinking. The reason is product scope: Claude Platform offers turning off thinking, where Claude answers with no reasoning first, only through the Messages API. The product that lacks the option and keeps thinking on at all times is Managed Agents.